**Practice problems: the Owner's decision in a Claude Enterprise MCP tunnel check**

In each problem, an Owner compares the engineer's list of expected certificate authorities (CAs) with an MCP tunnel's page in Claude Enterprise. "Unknown" means that no cluster or host uses the item and no Owner recognizes it.

**Problem 1.** Your own CA shows as revoked, nothing is unknown, and a connect token leaked. What happens next?

*Answer:* Calls fail until the CA is replaced. Have new connect tokens deployed first, and then ask the engineer to follow the "If the CA was revoked" steps.

**Problem 2.** Your own CA shows as revoked, and one token is unknown. Which finding drives the response?

*Answer:* The unknown token does, because the Owner follows only the first case that applies and the unknown-item case is listed ahead of the revoked-CA case. Revoke the token and respond to a compromised tunnel.

**Problem 3.** A CA replacement failed, a running proxy might still serve the old CA, and its fingerprint was never recorded. What can the Owner revoke?

*Answer:* No certificate on that tunnel can be revoked. The Owner contacts the organization's Anthropic account team and still checks the tokens.

**Problem 4.** The situation is that of Problem 3, but two certificates are unexplained and no Owner recognizes either. The unrecorded CA accounts for only one. Does holding off on revocation also put off the response?

*Answer:* It doesn't. An unknown certificate or token means responding to a compromised tunnel, revoked or not.